**An editor's sign-off on a 3,000-title job**

A university press wants new catalog blurbs for its whole backlist. The product spec says an editor approves the plan before the bulk job begins, and the developer is looking for where that gate lives.

Claude Managed Agents (beta) has no such gate. With dynamic workflows turned on, the agent itself determines when to start a workflow run, the background program that coordinates many agents. Permission policies cover the tools that the run's agents call, and they don't apply to starting the run.

The developer can still steer the decision through the system prompt or the `user.message`:

```text
Before you start a run, describe its phases and how many agents each one runs. Then wait for my go-ahead.
```

Nothing enforces this instruction, so the spec shouldn't promise a guaranteed approval. Dynamic workflows use the `multiagent_20261001` type, which isn't available on Amazon Bedrock.